`"enabled"` with `budget_tokens` is the one `thinking` configuration that makes Claude Haiku 4.5 and Claude Opus 4.5 think in the Messages API. It selects extended thinking, in which Claude thinks against a token budget, and the `budget_tokens` field is required with it. Both models return a 400 error for `"adaptive"`. Their thinking stays off when the request has no `thinking` field and when the type is `"disabled"`.